# How to start an MCP working group

A working group (WG) in the Model Context Protocol (MCP) project builds a concrete solution, such as a Specification Enhancement Proposal (SEP) or a reference implementation, and is led by Leads. These steps take a proposal from idea to running group.

1. **Check that the problem qualifies.** The MCP project forms a working group when a problem is widely acknowledged and solving it needs coordinated work.
2. **Decide whether to go through an interest group first.** An interest group is a discussion body that identifies and frames a problem. Earlier discussion there helps a proposal, but it is optional. If you already have a clear deliverable, you may propose the working group directly.
3. **Ask for sponsorship.** Both the group and its Leads must be sponsored. Post your request in the Discord channel closest to your topic, or in `#wg-ig-group-creation`.
4. **Submit a charter.** This step comes after sponsorship and falls to the proposers. A working group's charter includes an Authority and Decision Rights table, which records the decisions the group takes at each level.
5. **Settle the first member list.** The WG Lead approves the initial list of members.
6. **Put the reporting dates on the calendar.** Every MCP working group owes a quarterly update at the end of January, April, July and October. The update is posted as a document in the group's GitHub Discussions category.

Keep steps 3 and 4 in that order: sponsorship is obtained first, and the charter is submitted once the group has it.